The firmware group at a drone maker is absent from a searchable library of coding transcripts, although every other group shows up. The library's maintainer checks their setup: some run Claude Code through Google Cloud, and the rest authenticate with a Claude Console Developer API key.

Both setups fall outside the session transcripts of the Claude Compliance API. A Claude Code session is not captured when it authenticates with a Claude Console Developer API key, or when it runs through a third-party cloud platform: Amazon Bedrock, Google Cloud, or Microsoft Foundry.

The local session endpoints return sessions that users run on their machines while signed in with their Claude Enterprise account. They are read with a Compliance Access Key carrying `read:compliance_user_data`, and they are stable for Claude Code. The import code needs no fix. The gap comes from how those sessions were authenticated and routed.